**Stopping a GKE sandbox without losing the workspace**

A video-captioning service runs self-hosted Claude Managed Agents on GKE. An engineer has paused a suspicious session's agent and wants its code stopped while keeping the volume that holds its files.

On GKE the `/workspace` volume goes with the `sandbox` object, so she deletes the pod alone:

```bash
SANDBOX=$(kubectl -n cma get sandboxes \
  -l anthropic.com/session-id=sesn_local_011CZkZAtmR3yMPDzynEDxu7 \
  -o jsonpath='{.items[*].metadata.name}')
POD=$(kubectl -n cma get sandbox "${SANDBOX:?}" \
  -o jsonpath='{.metadata.annotations.agents\.x-k8s\.io/pod-name}')
kubectl -n cma delete pod "${POD:-${SANDBOX:?}}" --grace-period=1
```

The first command finds the sandbox by its session-ID label, where she substitutes her own session's ID. The second reads the pod's name from an annotation, for cases where it differs from the sandbox's name. The third deletes that pod, falling back to the sandbox's name when the annotation is empty. If nothing matches, she checks the ID and namespace and looks for a `Terminating` pod.